Two customers of a code-auditing service connected their Anthropic organizations on the same afternoon. One now shows extra access and the other shows none, and the developer suspects a bug.

The difference can be legitimate. In Anthropic's Verification Portal, an end customer links their user profile, the Claude Platform record that identifies their traffic, to their own organization. That step grants no approval. It lets programs the organization is approved for apply to requests carrying the user profile's ID, so an organization without an approval gains nothing from the link alone and can apply in the portal.

Cyber Verification Program access levels are the exception: the customer turns them on for each linked user profile on the program's page, and a level applies only where Anthropic allows it for the platform. The service should also confirm that its requests send the right user profile ID.